A Team or Enterprise user who can't install or use the Claude in Chrome browser extension should get in touch with the organization's admin. On those plans, the admin decides whether the extension is turned on for the organization, and can also limit the websites Claude may reach through allowlists and blocklists. These two admin controls are known as extension availability and site access.